# How to branch on exit codes when verifying skills with the MCP Inspector CLI

This Bash script verifies the skills of a stdio MCP server against SEP-2640 and reports why a run failed.

```bash
mcp-inspector --cli node build/index.js --method skills/list \
  --verify --require-digests 2>err.log
status=$?
case $status in
  0)  echo "verified" ;;
  1)  tail -1 err.log | jq .error ;;
  7)  echo "conformance, digest or size mismatch" ;;
  8)  echo "not every skill checked within read bounds" ;;
  9)  echo "a skill advertises no digests" ;;
  13) echo "empty catalog" ;;
  14) cat err.log ;;
  *)  tail -1 err.log | jq -r .error.code ;;
esac
exit $status
```

1. **Save stderr.** A non-zero exit writes a one-line JSON error envelope there. It always has `code`, a stable failure name, and `message`. It adds `cause` (the underlying error), `status` (the HTTP status) and `url` when those are known, with query-string secrets redacted.
2. **Separate the verification outcomes.** Exit `7` is a SEP-2640 violation, and `8` is an incomplete check. Exit `9` comes from combining `--verify` with `--require-digests`. Exit `13` (`skills_empty`) is non-zero because passing with no skills to verify would be false.
3. **Inspect `code` on exit `1`.** `usage` means the command line was refused: invalid JSON, a malformed or wrongly typed `--tool-arg`, an unsupported URL scheme, or a missing, unknown or conflicting flag. `error` means an unexpected break. More specific refusals keep their own names, including `events_unsupported` and `store_unavailable` for an unreadable secret store.
4. **Print the whole log on exit `14`.** The code `server_exited` means the stdio command couldn't be spawned or exited before answering. The server's own stderr sits above the envelope and explains why, so `tail -1` alone would hide it.